**I'm pretty new to the Zoom Video SDK. My Windows app syncs game state between players through custom commands, and when things get busy I start seeing error 8. What did I do wrong?**

You are sending too fast. The Zoom Video SDK command channel, which carries custom messages between participants, allows at most 60 messages per second. The Windows command channel example in the Zoom plugin from Anthropic's knowledge-work-plugins repository labels this failure Error 8 (Too Frequent) and gives going over that 60-per-second limit as its cause. The fix it prescribes is rate limiting on the sending side. Its own sample limiter leaves at least 17 milliseconds between sends, which works out to about 60 per second.